**Where the carry knowledge and tool list live in the LSEG plugin**

Domain knowledge on carry frameworks and risk metrics is kept in the fx-carry-trade skill of the LSEG Financial Analytics Plugin, while the available tools are described in a file named CONNECTORS.md. Both are pointed to by `/analyze-fx-carry`, the plugin's command for assessing FX carry trade opportunities. A reader who wants the reasoning behind carry metrics goes to the skill, and one who wants to check the tools goes to CONNECTORS.md.